**The `/recruiting-pipeline` skill**

`/recruiting-pipeline` is a skill that tracks and manages recruiting pipeline stages. It ships in the Human Resources plugin for Claude Cowork, together with other recruiting skills. These skills are already structured to compare interviewer scorecards against a rubric and to surface where a panel agrees and where it splits. They serve as a starting point, which a team can then customize with its own practices and expertise.